**Q: Experienced litigator here. If a contract section backs only part of what my demand asserts, I take it the demand-draft skill wants the cite split or the claim narrowed?**

Correct. The demand-draft skill in the claude-for-legal litigation-legal plugin requires that a pinpoint cite, a reference to a specific section, support the whole proposition. Its example is the assertion "Section 4.2 requires payment within 30 days upon invoice receipt." The cited section must cover the obligation, the trigger and the window. If it covers only one, the cite should be split, as in "Section 4.2 (payment obligation); Section 4.3 (30-day window)", or the proposition narrowed. According to the skill, a cite that backs only part of the demand lets the counterparty reply with the full text and flip the posture.